A developer at a travel booking company is drawing a map of where her team's data lives after adopting its own encryption key for Claude. She has sorted messages and files, and two boxes remain: teammates' account details and any records Anthropic might hold on to.

Both go under Anthropic's key. With customer-managed encryption keys (CMEK) on Claude Platform, account data for users in the organization is not encrypted with the customer's key. This data includes names, email addresses, and profile pictures. Preserved records are the second category: Anthropic can preserve specific records in three narrow cases, and those records are encrypted with Anthropic's key. On her map, message content and files sit under the company's key, while user account data and preserved records sit under Anthropic's.